**Viewing which tools the MCP Filesystem Server offers**

Once Claude Desktop has been restarted with the MCP (Model Context Protocol) Filesystem Server configured, a user can look at the server's available tools in four steps:

1. Find the indicator labeled "Add files, connectors, and more /" at the bottom left of the conversation input box, and click it.
2. Hover over "Connectors".
3. Click "Manage connectors".
4. Pick "filesystem" from the connector list.